**Q: With adaptive thinking on, will Claude skip the reasoning for trivial questions? I was counting on that with Claude Fable 5.2.**

It can, but don't count on it at high settings for that model. Adaptive thinking lets Claude determine how much reasoning each request needs. It reasons more when the effort level (the Claude API's `effort` parameter) is higher and when the query is more complex. An easier query may get a direct answer, though how often that happens varies by model. Claude Fable 5.2 and Claude Mythos 5.2, for example, think before almost every reply at `high` effort and above.